**Q: I assumed the StoreConnect Agent Skills plugin for Claude was only skills and agents, with no connection to StoreConnect itself. Is that right?**

No, that assumption is mistaken. The StoreConnect Agent Skills plugin includes a StoreConnect connector, and that connector connects to this host:

```
mcp.storeconnect.com
```

The connector appears first under "What’s included" on the plugin's Claude marketplace page, with the name "Storeconnect". It comes with the rest of the plugin's contents: skills such as `storeconnect-liquid`, commands such as `/sc-auth`, and agents such as `sc-salesforce-manager`. That last agent manages StoreConnect records through connected StoreConnect tools or Salesforce data tooling.